The claude-md-improver skill from the CLAUDE.md Management plugin (anthropics/claude-plugins-official) has a guideline headed "Keep it minimal" for changes to CLAUDE.md files. Under it, Claude is told to avoid four things: restating what is obvious from the code, adding generic best practices that are already covered, recording one-off fixes unlikely to recur, and writing verbose explanations when a one-liner suffices.